An intake in Anthropic's legal-clinic plugin, built for law school clinics, starts from the clinic's own settings: which practice areas it covers, which intake templates it uses (per area when there are multiple), how supervision is styled, which jurisdiction applies and which triggers raise flags. All of these live in a single file, and loading it is the first numbered instruction that the `/legal-clinic:client-intake` skill in anthropics/claude-for-legal gives Claude:

```
~/.claude/plugins/config/claude-for-legal/legal-clinic/CLAUDE.md
```